**The HKCU registry as a Claude Code managed source**

The HKCU registry is the lowest-ranked managed settings source in Claude Code, stored as the `Settings` value under `HKCU\SOFTWARE\Policies\ClaudeCode`. It is a source on Windows. On WSL it becomes one only after the HKLM registry or the Windows managed settings file turns `wslInheritsWindowsSettings` on and the HKCU value sets that key as well. Claude Code selects HKCU only when two conditions hold: no admin document is present above it, and no host-supplied parent settings supply a restrictive key.